`local_<uuid>/` is the second of two names that a session working directory can have in Claude Desktop on third-party (3P). A new session normally gets the first eight characters of its UUID, and gets `local_<uuid>/` when that short name is already in use. Directories created by an earlier version of Claude Desktop also keep the longer name. Backup, collection, or endpoint tooling that matches by name should match both, and should search only the directory that holds the `local_<uuid>.json` files, since parent directories can also have eight-character names.